To get an audit trail of what happens in Claude for Excel, PowerPoint, Word, and Outlook, including prompt content, document references, tool inputs and outputs, surface, and session identifiers, an administrator needs spans that have not passed through the allowlist filter used for Anthropic's collector. Claude for M365 provides them once a custom OpenTelemetry collector endpoint is configured. Because prompts and document content land there, access controls and retention for the endpoint must be set accordingly. When an administrator-managed settings document delivers the collector, only its selected content categories arrive.